**Worked Example: Checking File Writes with a PreToolUse Hook**

Suppose a Claude Code plugin should examine file writes and edits before they happen. The hook-development skill of the plugin-dev toolkit points to PreToolUse, a hook event that executes before any tool runs and is used to approve, deny or modify tool calls.

The hook type comes first. The skill recommends prompt-based hooks, which apply LLM-driven decision making for context-aware validation, and PreToolUse is one of the four events it lists as supported, along with Stop, SubagentStop and UserPromptSubmit.

Because the hook belongs to a plugin, it goes in `hooks/hooks.json`. That file requires a `hooks` wrapper around the events and allows an optional `description`, omitted here:

```json
{
  "hooks": {
    "PreToolUse": [
      {
        "matcher": "Write|Edit",
        "hooks": [
          {
            "type": "prompt",
            "prompt": "Validate file write safety. Check: system paths, credentials, path traversal, sensitive content. Return 'approve' or 'deny'."
          }
        ]
      }
    ]
  }
}
```

The matcher and prompt are the skill's own example. The prompt names four things to inspect, namely system paths, credentials, path traversal and sensitive content, and it asks for 'approve' or 'deny'.

The skill gives this shape for PreToolUse output:

```json
{
  "hookSpecificOutput": {
    "permissionDecision": "allow|deny|ask",
    "updatedInput": {"field": "modified_value"}
  },
  "systemMessage": "Explanation for Claude"
}
```

Inside `hookSpecificOutput`, `permissionDecision` takes one of "allow", "deny" or "ask", and `updatedInput` carries any modified fields. The `systemMessage` beside it is an explanation for Claude.